**Which JSON binds `shift-enter` in Zed's terminal for Claude Code?**

To make `shift-enter` send the text `\u001b\r` in Zed's `Terminal` context, Zed's `keymap.json` needs this entry in its top-level array of keybinding blocks:

```json
{ "context": "Terminal", "bindings": { "shift-enter": ["terminal::SendText", "\u001b\r"] } }
```

The action that does the sending is `terminal::SendText`. This is the exact block that Claude Code asks you to paste in yourself after its `/terminal-setup` command fails to complete the keymap update and leaves the file unchanged.